**How close is a session to its spending limit?**

Answering this for a Claude Managed Agents session takes two values, both in cents. Spend so far, priced at public list rates, is an integer string: an `amount` of "320" means $3.20. It comes with a `currency` inside `usage.list_cost`. The limit is stored separately and exists only if one was set when the session was created; there "500" means $5. It is the `budget` object, which updates may change or remove and nothing more.